**Telling Azure who receives the role in Claude CMEK setup**

A role assignment needs a recipient, and for Claude's customer-managed encryption keys (CMEK) on Azure Key Vault that recipient is Anthropic's service principal. Running `az ad sp create --id 8635ae1a-3e5d-44e8-a4ed-e0f614466f87` creates it and outputs an `id`. Copy that `id` into the command below in place of `<sp-object-id>`; `VAULT_ID` holds the vault's `id`.

```bash
az role assignment create \
  --role "Key Vault Crypto Service Encryption User" \
  --assignee-object-id <sp-object-id> \
  --assignee-principal-type ServicePrincipal \
  --scope "${VAULT_ID}/keys/<your-key-name>"
```

The two flags that identify Anthropic are `--assignee-object-id` and `--assignee-principal-type ServicePrincipal`.